**Measuring how much of a Claude prompt was stored versus reused**

Knowing whether a prompt caching setup pays off comes down to two numbers that the Claude API returns in a response's usage data. One is the quantity of tokens pulled from an existing cache entry, reported as `cache_read_input_tokens`. The other is the quantity newly stored at the request's `cache_control` breakpoints, reported as `cache_creation_input_tokens`. Logging both across requests shows how writes and reads develop as the strategy runs.